**Looking for the model check on the wrong endpoint**

An aquarium-supply wholesaler's software vendor wants to learn, before tightening its AWS account, whether each Claude model it calls can run without storing requests. The developer hunts for such a lookup on `bedrock-runtime` and comes up empty.

The lookup exists only on the `bedrock-mantle` endpoint of Amazon Bedrock. AWS's data retention guide (https://docs.aws.amazon.com/bedrock/latest/userguide/data-retention.html) lists it under "Check a model's effective mode and allowed modes". In the setup for zero data retention (ZDR), it is sent for every model you use other than Claude Fable, ahead of changing the retention mode to `none`.

When `allowed_modes` includes `none`, the account can use that model with ZDR. Otherwise, leave the mode alone and contact the Anthropic account team. A model that the request can't find might be offered only on `bedrock-runtime`, and gets a test request after the mode is set.